Account deletion has a limited effect on Security posture attestations in claude.ai. Once the account of the person who attested to a security control is deleted, Anthropic keeps the attestation's fields but without that person's account. The comment, the written answer saved with the attestation, is kept. The Activity Feed can hold a separate record of who attested, and deleting the account does not delete that record.